Before important calls, Kwame keeps two handwritten columns, deals his company won and deals it lost, and tries to spot what separates them. The list comes from memory and is never finished by the time the call starts.

Claude builds a better version when asked to prepare for a deal. It searches the connected CRM, such as HubSpot or Salesforce, for comparable deals and identifies patterns in wins versus losses. It then creates a deal preparation artifact, a brief holding the key insights and data points, which Kwame can scan right before he dials in. To get one, he connects his CRM, describes the deal, says what he wants to learn from similar opportunities, and adds a line such as "Create an artifact I can scan before my next call."